The Claude Platform release notes are a dated record of changes to the platform. Entries report when a model, feature, parameter or default was added or changed. They are published at `https://platform.claude.com/docs/en/release-notes/overview.md`, and the recent entries are the ones to read when checking what is new on the Claude API.